Archive Federation Issuer is the Claude API endpoint that archives one federation issuer. It is a POST request to the issuer's own path with `/archive` appended, where `{federation_issuer_id}` names the issuer:

```
POST /v1/organizations/federation_issuers/{federation_issuer_id}/archive
```

The request requires an OAuth access token with the `org:admin` scope, obtained from `ant auth login --scope org:admin` or a workload identity federation rule. Admin API keys are not accepted.